To choose scopes per request instead of relying on a Zoom app's build flow defaults, the app adds two parameters to its authorize URL:

```
&scope={required_scopes}&optional_scope={optional_scopes}
```

Users then decide whether to grant the optional ones, a choice that granular (fine-grained) scopes support. The request without those parameters takes the defaults:

```
https://zoom.us/oauth/authorize?response_type=code&client_id={CLIENT_ID}&redirect_uri={REDIRECT_URI}
```

In the Zoom plugin's zoom-oauth skill (anthropics/knowledge-work-plugins), this plain form is called basic authorization, and the form with custom scopes is called advanced authorization.